**Documenting how connector traffic is retained**

A developer adding a remote plant-database server to a gardening chatbot is writing the project's architecture notes. A teammate has filled in the data-handling line with "nothing stored", assuming these Claude requests fall under zero data retention (ZDR).

That line needs correcting. The chatbot uses the MCP connector, the beta feature that lets the Messages API call tools on remote Model Context Protocol (MCP) servers. It is not eligible for ZDR and is not eligible for HIPAA. This applies to `/v1/messages` requests that include `mcp_servers`.

Data exchanged with MCP servers is retained according to Anthropic's standard data retention policy, and that covers tool definitions as well as execution results. The developer rewrites the note to say that the plant-database tool definitions and lookup results are kept under the standard policy, and that ZDR arrangements do not cover this feature.